Platform deployments, meaning platforms that serve Claude to their own end users, are excluded from the request route to Access Transparency, the Compliance API record of human access by Anthropic personnel. Another route exists: attaching a customer-managed key can turn the feature on. A platform that offers Enterprise Frontier Safeguards to its customers should follow Anthropic's separate guidance on when and where Access Transparency turns on. The Anthropic account representative can discuss a specific use case.